**Our Claude Opus 5 integration works fine and nobody has complained. Give me a concrete reason to touch it.**

There are two: price and recency. Claude Opus 5 is now a legacy model, and Anthropic suggests that you consider migrating to Claude Opus 5.6, the current Opus model. At base rates, Claude Opus 5.6 charges $4 per million input tokens (MTok) and $20 per million output tokens, while Claude Opus 5 charges $5 and $25. The reliable knowledge cutoff, meaning the date through which a model's knowledge is most extensive and reliable, is Oct 2026 for Claude Opus 5.6 and May 2026 for Claude Opus 5. Claude Opus 5 is still available, so you can schedule the move instead of rushing it.